The morning after a research consultancy finished moving personal Claude accounts into its Claude Enterprise workspace, three analysts write to admin Noor. When they try to log in, a message tells them to contact their admin.

Noor should check the seat count. Domain claiming, the Enterprise-only feature that migrates personal Free, Pro and Max accounts on a verified domain, can bring in more people than the organization has seats available for. How the shortage appears depends on where the Enterprise plan was purchased:

- **Directly through Anthropic:** the admin sees an error message in organization settings prompting them to buy more seats.
- **Through the AWS Marketplace:** migrated users see a message asking them to contact their admin when they try to log in after the migration.

Noor's consultancy bought its plan through the AWS Marketplace, so the analysts' message matches what a seat shortage looks like there.